**When an earlier fix has already failed**

If the recurrence check turns up a previous corrective and preventive action (CAPA) that failed, the new 8D report has to deal with the reason that fix did not last. The place for this is D7, the section describing the change at system level. Anthropic's Claude for Manufacturing plugin sets this rule in its root-cause-capa skill, which investigates nonconformances and drafts the 8D.